For a travel-booking agent's activity timeline, a developer keeps her own copy of each tool's approval settings and matches it against the calls to label them "ran freely" or "needed approval". The copy keeps drifting out of date.

Claude Managed Agents (beta) already records this on the events, under any permission policy. Each `agent.tool_use`, `agent.mcp_tool_use` and `agent.custom_tool_use` event describes the check in two fields. `evaluated_permission` is the outcome: `"allow"`, `"ask"` or `"deny"`. `evaluation` is an object whose `type` names the policy behind that outcome. A paused call includes:

```json
{
  "evaluated_permission": "ask",
  "evaluation": {"type": "always_ask"}
}
```

Likewise, `{"type": "always_allow"}` goes with `"allow"`. Her client should expect `evaluation` to be missing for calls to tools that aren't enabled and for events older than the field. On Amazon Bedrock, custom tool events carry `evaluated_permission` only if one of the agent's custom tools sets a policy.